Planning to speed up a screenplay-feedback tool on the Claude API, a writer-turned-developer intends to pick a model first, lock it in, and adjust how hard it works afterwards.

That order can miss the best setup, because model, effort and thinking form one space. A larger Claude model at lower effort can beat a smaller one at higher effort on both axes, or the reverse can hold, and the eval on this workload shows which.

In a measured latency search the three are therefore swept together, each combination counting as one configuration. The sweep includes models above the one the tool uses now as well as those below it. Every other lever stays at its baseline setting, meaning the way the current setup has it, while the sweep runs.